A successful response does not prove that the sandbox started when events are sent to a beta Bedrock API session that has an `s3_mount` or `s3_object` resource. In such a session on the Claude Platform, the request skips waiting for the sandbox and succeeds even if startup fails. The session holds on to the messages it accepted, so resending them is to be avoided. The operation described is Send Events, at `POST /anthropic/v1/sessions/{session_id}/events`.